**Claude copied some of my local files to the cloud during a Cowork task. How do I get rid of those copies? Pro plan.**

Delete the session. When a Cowork task needs a file from one of your connected folders in the cloud, Claude fetches a copy of that file. On Pro, Max, and Ultra plans, deleting the session deletes those fetched copies too, per Anthropic's data retention practices. You're on Pro, so this covers you. The retention practices are described in the privacy article at https://privacy.claude.com/en/articles/10023548-how-long-do-you-store-my-data.